The team behind a language-learning chat app wants tests that confirm what their code sends to Claude and how it handles a known reply. Their current plan is to write a small fake web server.

The Anthropic Rust SDK (beta) ships a mock client for this. Turn it on with `cargo add anthropic --features test-util`, then use `MockHttpClient`. You queue responses on the mock, call through `api.client()`, and inspect the requests that it recorded.

```rust
use anthropic::{
    transport::mock::MockHttpClient,
    types::messages::{Message, MessageCreateParams, MessageParam, Model},
};

let api = MockHttpClient::new();
api.push_message(Message::mock("Hi!"));

let params = MessageCreateParams::builder()
    .model(Model::ClaudeOpus5_6)
    .max_tokens(1024)
    .messages([MessageParam::user("Hello, Claude")])
    .build();
let message = api.client().messages().create(params).await?;

assert_eq!(message.text(), "Hi!");
assert_eq!(api.last_request().json()["max_tokens"], 1024);
```

The first assertion checks the queued reply, and the second reads the body of the last recorded request as JSON.